# Timeline: how schedule timestamps change over an Anthropic deployment's life

In the Anthropic Terraform provider (public beta), the `anthropic_beta_deployments` data source shows a Claude Managed Agents deployment's recurring schedule under `items.schedule.cron`. Two of its four read-only attributes define the schedule: `expression` and `timezone`, the latter an IANA identifier such as "UTC" or "America/Los_Angeles". The other two, `last_run_at` and `upcoming_runs_at`, are computed timestamps, and this timeline follows them.

1. **Before any scheduled run completes.** `last_run_at` is null. For an active deployment, `upcoming_runs_at` is non-empty and holds up to 5 timestamps of upcoming cron occurrences.

2. **A listed time arrives.** According to the provider's documentation, each fire is offset by a small per-schedule jitter. The run starts at or shortly after its listed time.

3. **The scheduled run completes.** `last_run_at` now has a value, which is the time the most recent scheduled run actually started.

4. **A manual run takes place.** `last_run_at` stays as it was, because manual runs do not update it.

5. **The deployment is paused.** `upcoming_runs_at` remains non-empty. Its timestamps reflect what the schedule would do if the deployment were unpaused.

6. **The deployment is archived.** Once `archived_at` is set, `upcoming_runs_at` is empty, while `last_run_at` is preserved. Archived deployments appear in the data source only when `include_archived` is true, since that argument defaults to false.